**`@Claude !restart` in Claude Tag**

`@Claude !restart` is a command you send inside a Slack thread:

```
@Claude !restart
```

Claude Tag archives the stuck session and starts a fresh one that uses your organization's current configuration. The new session still reads the thread. As an alternative, open a new thread, restate your request, and paste a link to the old thread so Claude picks up the context.